A firmware build helper has two annoyances. Compiler errors reach Claude in a separate lump, detached from the lines that preceded them, and stopping a stuck build leaves child processes running.

Both relate to how the application launches the shell for the Claude API's bash tool (`bash_20250124`), which has Claude request commands for the application to execute. In Python, start the session like this:

```python
import subprocess

keys = ["ANTHROPIC_API_KEY", "ANTHROPIC_AUTH_TOKEN", "ANTHROPIC_IDENTITY_TOKEN"]
unset = [arg for key in keys for arg in ("-u", key)]
process = subprocess.Popen(
    ["/usr/bin/env", *unset, "/bin/bash"],
    stdin=subprocess.PIPE,
    stdout=subprocess.PIPE,
    stderr=subprocess.STDOUT,
    start_new_session=True,
    text=True,
)
```

Setting `stderr=subprocess.STDOUT` interleaves errors with ordinary output, so each message lands where it occurred. Setting `start_new_session=True` puts the shell in its own process group, which allows a timeout to kill every child process. The timeout itself is separate code that the application has to add.